**How do I close a Safety Case through the API?**

*New to the Safety Cases API on Claude Models on Google Cloud (Anthropic managed). Which call closes a case, and what access does it take?*

Responding to the case closes it. Send the response to this route:

```
POST /v1/compliance/review/cases/{id}/respond
```

The IAM permission it checks is `complianceReviewCases.update`, and among the predefined roles only `roles/claude.admin` includes that. Because a response closes the Safety Case, read the case first with `GET /v1/compliance/review/cases/{id}`, which needs `complianceReviewCases.get`. These compliance permissions apply to every workspace in your organization.